**`blockReadsOutsideWorkingDirectories` in Auto mode**

`blockReadsOutsideWorkingDirectories` is a setting that concerns reads outside a session's folders, and its behavior changed in Claude Desktop v19.39161.1 (2026-12-17). The change applied to third-party (3P) deployments where Claude uses Anthropic's API directly. In Auto mode, a shell command that might read outside the session's folders no longer asked, and Auto mode's safety check decided on it. Claude's file tools were unaffected and still refused such reads.